**Allowing 64,000 output tokens**

*New to the Claude API and using the Rust SDK. I want to let the reply run up to 64,000 tokens. What do I write, and does anything else have to change?*

Set the output limit on your request parameters with `max_tokens`, and keep the returned value:

```rust
let params = params.max_tokens(64000);
let mut stream = client.messages().create_stream(params).accumulate().await?;
```

One other thing does change: the method that you call. A limit of 64,000 is above 21,333, and past that threshold the non-streaming `create()` fails before sending when the default timeout is in effect. That is why the second line uses `create_stream()`, the streaming call. With `accumulate()` placed before `.await`, you can later fetch the whole reply through `stream.final_message().await?`.